**We deny `Edit(//secrets/**)` in our Claude Agent SDK agent, so nothing it does can change that directory, correct?**

That isn't correct. With this deny rule, Claude Code stops Claude's own file tools, such as `Edit`, `Write`, and `NotebookEdit`, from writing under `/secrets` on disk. It doesn't reach inside programs that Claude launches. If Claude runs a script and the script opens a file by itself, the script is still able to write under `/secrets`.

Closing that gap for sandboxed commands takes two more steps: enable Bash sandboxing, then list the path in the `denyWrite` setting. The `Edit` deny rule handles the file tools, and `denyWrite` keeps sandboxed commands from writing to the directory.